A user who wants a tabbed status page for a project, kept private at first and shared with teammates when ready, can get one from the Claude plugin marketplace. The page is hosted on claude.ai as an artifact, published through the built-in Artifact tool, and sharing happens from the claude.ai viewer. The plugin that generates and publishes this page is called Project Artifact.